A parsimonious model is the goal when choosing covariates for a primary endpoint, so a protocol explains why each covariate is included and how selection will work, or indicates that the decision is left to the Statistical Analysis Plan (SAP). It also names the procedure, for example ANCOVA (Analysis of Covariance), logistic regression, multiple regression or repeated measures mixed models, and describes the factors in the model. These instructions belong to Section 9.4.2 of the protocol template in Anthropic's clinical-trial-protocol skill, in the anthropics/healthcare repository.